**Q: I've reviewed agreements for years and never comment until I've reached the last page. I gather Anthropic's review-contract skill works the same way?**

It does. The review-contract skill in the Legal Productivity Plugin (anthropics/knowledge-work-plugins) has Claude read the entire contract before flagging issues. The reason it gives is that clauses interact with each other. Its example is that an uncapped indemnity may be partially mitigated by a broad limitation of liability. The wording is "may be partially mitigated," so the skill does not say that one clause cancels the other. The full read is the third of five steps in the clause-by-clause analysis, and it comes before each material clause is analyzed against the organization's playbook position.